**Q: I mounted the key's Secret at `/etc/agent-proxy/agent-proxy-key` and `doctor` rejects it. What did I do wrong?**

The mount path is the problem. In a Kubernetes pod for Claude Code's self-hosted Agent Proxy (public beta), the `doctor` command refuses a Secret volume's linked files at `/etc/agent-proxy/agent-proxy-key`. Mount the Agent Proxy key's Secret at a different path, then set the `SELF_HOSTED_AGENT_PROXY_KEY_FILE` environment variable to the key file.

The example Deployment's container mounts the key's volume at `/etc/agent-proxy-key` and points the variable at the file inside it:

```yaml
env:
  - name: SELF_HOSTED_AGENT_PROXY_KEY_FILE
    value: /etc/agent-proxy-key/agent-proxy-key
volumeMounts:
  - name: key
    mountPath: /etc/agent-proxy-key
    readOnly: true
```